**Leaving room for another result from the same tool call**

To keep sending output for one tool call over several messages on the Claude API, the application must signal each time that the work isn't over. A single value does that:

```json
{
  "type": "tool_result",
  "tool_use_id": "toolu_01",
  "content": "Started job 12. The tests are still running.",
  "status": "running"
}
```

Either alternative shuts the call: `completed` for an ordinary ending and `failed` for an ending with an error. All three are values of the `status` field, which async tools use for slow custom tools on models that support them.